**Q: Minimal changes to make my existing `run_tests` tool async on the Claude Messages API?**

There are two, and neither touches the `run_tests` definition.

First, declare the wait tool in `tools`, next to your own tools:

```json
{ "type": "wait_20261101", "name": "wait" }
```

Second, answer the call twice. The first `tool_result` block has `status: "running"`:

```json
{ "type": "tool_result", "tool_use_id": "toolu_01", "content": "Started job 12. The tests are still running.", "status": "running" }
```

Later, send another `tool_result` block for the same call:

```json
{ "type": "tool_result", "tool_use_id": "toolu_01", "content": "227 passed, 1 failed: test_login" }
```

The name, description and `input_schema` of `run_tests` stay exactly as they were. A call becomes async through how your application answers it.